Three things go wrong in a translation agency's nightly run. The dispatcher never exits after the last document, a job held by a machine that crashed just sits there, and a developer's attempt to wait five seconds for new jobs falls outside the allowed range.

The agency runs a self-hosted Claude Managed Agents environment and claims jobs with the Python SDK's work poller, which has an option for each problem. `drain` stops the poller once the queue is empty. `reclaim_older_than_ms` re-claims work items that are leased to a dead worker. `block_ms` accepts values from 1 to 999, or `None` for non-blocking, so 5000 is too large.

```python
async for work in client.beta.environments.work.poller(
    environment_id=environment_id,
    environment_key=environment_key,
    block_ms=999,
    reclaim_older_than_ms=2000,
    drain=True,
    auto_stop=False,
):
    ...
```